If the loop runs out of turns while Claude is still writing a summary on a worker thread, no later turn remains to pick up the result. The fix is to block on the outstanding future, swap the block into the history with the `swap_in` helper, and only afterward save or resume the conversation. Python code for background compaction, the beta on the Claude API, ends this way, with `sent` as the number of messages the request held:

```python
if pending is not None:
    swap_in(history, pending.result(), sent)
executor.shutdown()
```